**Q: I saw a Seedance image-to-video model listed in the QuickDesign skill for Claude Code. Is that the one I'm supposed to use for UGC-style clips?**

Usually not. The QuickDesign skill, published in the anthropics/claude-plugins-community repository on GitHub, includes a model card for Seedance 2.0 Image-to-Video under the slug `seedance-2.0-i2v`. Its front matter files it in the `video_generate` category, lists the provider as fal or kie, and gives it the status "niche". The card's own description calls it a niche model that is "almost never the right pick for UGC." For UGC video the skill says defaults must come from `seedance-2.0-r2v`, the Seedance 2.0 reference-to-video model, instead.